A line such as `[elapsed 252s / 600s]` tells a Claude agent that 252 seconds of team time have passed against a budget of 600. In the Claude Cookbook multi-agent latency notebook (Python, Messages API, default model `claude-fable-5-1`), that second figure is the whole of what the lead and helpers are told about the budget: their prompts get no added words explaining it. You produce this form of the line by passing `latency_budget_seconds` to `run_team`. Expect the effect to vary on Claude Opus 5 and earlier models, which have not been fully tested.